# Code review: a recovery runbook for a Docker Compose MCP tunnel token switch

**Context.** Swapping the connect token of a Claude Enterprise MCP tunnel on Docker Compose overwrites `data/connect-token` and briefly runs a second tunnel client, whose container ID the shell stores in `$NEW`. The draft under review handles a second client that never logs `relay authenticated`. It says: open a fresh terminal, remove the container, and investigate tomorrow.

**Comment 1: stay in the original shell.** `$NEW` was set during the switch, and recovery runs in that same shell.

**Comment 2: read the logs, then remove.** Use this order:

```bash
docker logs "$NEW"
docker rm -f "$NEW"
```

**Comment 3: "tomorrow" leaves a risk open.** The old tunnel client continues to serve, but a restart makes it read the stored file, which now has the new token. When the cause can't be corrected immediately, put the old token back by rerunning the **Store the new token** command from the deployment directory and entering the old value from your secrets manager:

```bash
(
  sudo -v && printf 'Connect token: ' && read -rs TOKEN; echo
  [ -n "$TOKEN" ] && printf %s "$TOKEN" |
    sudo install -m 0400 -o 65532 -g 65532 /dev/stdin data/connect-token &&
    sudo ls -l data/connect-token
)
```

**Comment 4: finish the sequence.** The draft stops after removal. The full order is to remove the second client, restore the old token if needed, correct the cause, and then repeat the switch beginning at **Store the new token**. If the logs showed `at capacity`, the correction is the guidance titled "The tunnel is at capacity".